When a customer returns a rental car and types a complaint into the app, the agent at the counter wants the gist before that customer walks up. The developer has a Python backend and needs a Claude call that comes back quickly.

A time-sensitive Messages API request uses Claude Haiku 5.5, which offers the fastest response times, at `low` effort. Effort is that model's main control for speed and cost, and it is set through the `output_config` parameter:

```python
message = anthropic.Anthropic().messages.create(
    model="claude-haiku-5-5",
    max_tokens=1024,
    output_config={"effort": "low"},
    messages=[
        {
            "role": "user",
            "content": "Summarize this customer feedback in 2 sentences: [feedback text]",
        }
    ],
)
```

The prompt asks for only two sentences, yet `max_tokens` is 1024. That figure is deliberate, because it leaves room for thinking. The parameter is a hard limit, and the API cuts off a response that reaches it.